**A solo review call that still asks for everything**

A small project runs code review on Claude Sonnet 5 as one model call, with nothing after it that checks the findings. Its maintainer can nonetheless adopt the recommended prompt that begins "Report every issue you find," even though that prompt mentions verification happening separately. No real second stage has to exist. Relocating confidence filtering away from the finding step often improves results, so that change remains worth considering.